Choosing the right beta header for a Claude Managed Agents memory store request starts with one check: is the request going to Amazon Bedrock? If it is, the required value is `managed-agents-2026-04-01`. If it is going to Claude Models on Google Cloud (Anthropic managed), Claude Platform on AWS or the Claude API, the required value is `agent-memory-2026-07-22`. Amazon Bedrock and Claude Platform on AWS are separate platforms and take different headers. Memory stores, which hold agent memory across sessions, are in beta on all four.